Handing a refused Claude API request to a different model raises two practical questions. Which models are able to take it over, and which parts of the request should change when one does? Claude Platform documents both answers. The model that steps in is called a fallback model, and the eligible models and the request changes are listed under Fallback models.